Moving an old Haiku integration between the Claude API, Amazon Bedrock, and Claude Models on Google Cloud (Google managed) does not avoid a retirement, because two early Haiku models are retired on all three. Those models are Claude Haiku 3.5 and Claude Haiku 3. A project that still names one of them, for instance through the Google Cloud ID `claude-3-5-haiku@20241022`, can migrate its Messages API code to Claude Haiku 5.5.